Late on a Sunday, the owner of a landscaping crew is worried that there may not be enough in the bank to pay his people next month. He has Anthropic's Small Business plugin installed but has never learned the names of its skills.

The plugin says nothing needs memorizing, because it includes a router that understands plain English. Its cash-flow-snapshot skill is meant for exactly this kind of worry. It is to be used when someone asks "forecast my cash flow" or "will I make payroll," mentions "runway," or says "cash crunch." The skill's own quick-start example is the question "Will I make payroll next month?" In response, Claude pulls the bank balance, receivables, payables and fixed costs from connected sources, calculates inflows and outflows over 30, 60 and 90 days, and flags specific risks by name.